**Q: My Claude Tag sync tool lists existing resources, then creates or deletes to match a config file. One scope or two?**

Two. In the Claude Tag API (beta, Claude Enterprise only), scopes on the Enterprise Admin API key split by HTTP method. `read:claude_tag` opens every `GET` endpoint, which your listing step uses. `write:claude_tag` opens every `POST` and `DELETE` endpoint, which your create and delete steps use. The write scope doesn't include reads, and no other scope grants access to this API.

One detail helps tools that never list anything: a key holding only `write:claude_tag` still gets the changed resource back in the response to its own change. Since your tool starts by reading current state, it needs both scopes.